**Q: What does Claude Cowork actually do once I hand it a task?**

Claude Cowork is the part of Claude Desktop that Anthropic intends for work people would rather hand off. In Anthropic's description from June 22, 2026, Claude researches across approved sources, works with the files already on the device, and builds the deliverable. It surfaces the results when it is done. Cowork sits beside chat and Claude Code in the same app, including for organizations that use Claude Desktop through AWS, Google Cloud, or Microsoft Foundry.